**Worked example: a model picker on Google Cloud (Anthropic managed)**

A developer is building a menu of Claude models for an internal tool. The menu shows one page of models at a time and has a Back button. The team reaches Claude through Google Cloud, Anthropic managed, so the List Models URL contains the team's project ID and workspace ID, and a gcloud access token authenticates the call:

```bash
curl https://claude.googleapis.com/v1/projects/$ANTHROPIC_GOOGLE_CLOUD_PROJECT/locations/global/workspaces/$ANTHROPIC_GOOGLE_CLOUD_WORKSPACE_ID/invoke/v1/models \
    -H 'anthropic-version: 2026-10-21' \
    -H "Authorization: Bearer $(gcloud auth application-default print-access-token)"
```

For the menu rows, the developer studies the sample List Models response in the Claude API reference. Its entry has `type` `model`, `id` `claude-opus-5-5`, `display_name` "Claude Opus 5.5", `line` `opus` and `lifecycle` `active`. The mapping follows directly: the human-readable `display_name` becomes the label, the unique `id` becomes the stored value, and `line` groups the rows, so Claude Opus 5.5 goes under an Opus heading. Because `line` is `null` for a model that belongs to no line, and a line should not be inferred from the `id`, such models get an ungrouped row.

Paging uses the fields beside the `data` array. A List Models response has three of them at the top level: the boolean `has_more`, plus `first_id` and `last_id`, either of which can be a string or null. The Back button depends on `first_id`, which is the first ID in the current `data` list. The tool saves it with each page, and on a click it repeats the request with that value in the `before_id` query parameter, which returns the page immediately before that model.